A session-management component, in Optiver's exchange connectivity work, is the software that handles login, heartbeats, message sequencing and error recovery for a connection to an exchange. Every connection needs one. The trading firm's systems must connect to an exchange in order to trade on it, and each exchange has its own version of the protocols that carry orders and prices.